# Post-incident review: two of four Claude API keys stopped after a contractor's removal

**Summary.** A contractor named Tomas was removed from a Claude Console organization at the end of his engagement. He had created four API keys. The next morning two of them no longer worked and two still did. The team had assumed that all four would share one fate, but on Claude Platform the effect of removing a user depends on the type of each key.

**Findings**

| Workload | Key type | Result |
| --- | --- | --- |
| Nightly report script | Tomas's personal key | Stopped |
| Coding sessions | Key in the Claude Code workspace | Stopped |
| Support chatbot | Workspace API key in the production workspace | Kept working |
| Data pipeline | Service account key | Kept working |

**Explanation**

The report script failed because a personal key is linked to its user's account and stops working once that user is removed from the organization.

The chatbot was unaffected because workspace API keys continue to work after a removal. The Claude Code workspace is the exception to that rule: each key there is bound to the member who created it, so Tomas's key ended with his membership.

The pipeline's key acts as a service account (`svac_...`), a non-human identity. Removing the person who created such a key doesn't disable it. Archiving the service account does.

**Actions**

1. Move the nightly report off a personal key and onto a service account key.
2. Rotate the two surviving keys, because Tomas had handled them and his removal left both usable.
3. Record the type of every key before the next removal, so that outages and leftover access are both predicted.